A team might reach Claude through Microsoft Foundry, through Claude Models on Google Cloud in either the Google managed or the Anthropic managed form, through Claude Platform on AWS, through Amazon Bedrock including bedrock-runtime, or through the Claude API itself. On every one of these, a stable feature lets the team run its own code around SDK requests and responses. That feature is Anthropic SDK middleware.